With `auth.refuse_server_api_key: true` in its YAML settings file, a self-hosted Claude Managed Agents server turns away the server API key on all of its routes. The default is `false`, and no environment variable sets it. Two conditions come with `true`. First, `auth.issuers`, the list of accepted OpenID Connect issuers, must contain at least one entry. Second, any admin CLI command that takes the server API key stops working and fails.